**What an `ant apply` plan includes**

The plan that `ant apply` prints (Anthropic CLI 2.18.0 or later, Claude Managed Agents files) draws on three sources. It covers the files passed on the command line, everything those files reference, and whatever `claude-lock.json`, the record of earlier applies, already tracks. Referenced resources are applied in dependency order with their IDs filled in. As a result, a plan can create or change resources that the command never named, so read it in full before approving:

```sh
ant apply --dry-run -v deployments/nightly.md
```